Calling models through the `vertex` provider from a self-hosted Claude Managed Agents server takes a location and a Google Cloud project. The location must always be configured, while the project can be skipped if the Google credential already names one. The `bedrock` provider has no project setting, and it falls back on the AWS SDK's default chain when you give it no Region. The Region or location goes in `inference.region` (`CMA_INFERENCE__REGION`), which only those two providers use, and the project goes in `inference.project_id` (`CMA_INFERENCE__PROJECT_ID`).